**`claude mcp serve` and `sandbox.excludedCommands`**

`claude mcp serve` is a Claude Code command whose handling of sandbox settings changed in version 2.1.326 (November 16, 2026). That release made it ignore the `sandbox.excludedCommands` setting. Anyone running Claude Code this way should not count on entries in `sandbox.excludedCommands` having an effect there, since the command no longer takes the setting into account.